A property management tool attaches a tenant's maintenance log to an agent session without saying where it should go. The developer then looks for the log under its own filename, `maintenance_log.txt`, in the uploads folder and does not find it.

In Claude Managed Agents (beta), the `mount_path` field of a file resource is optional. When it is left out, the file is placed at `/mnt/session/uploads/<file_id>`, so the location ends in an ID. His Python resource entry has no path:

```python
resources = [{"type": "file", "file_id": file.id}]
```

He can keep it that way, making sure the uploaded file has a descriptive name so the agent can identify it. For a location he can quote in instructions, he adds `"mount_path": "/maintenance_log.txt"`, which puts the log at `/mnt/session/uploads/maintenance_log.txt`.